**Detecting a refusal or other early stop (Managed Agents, Rust)**

A client following a Claude Managed Agents session (beta) may want to know that the session stopped early, for example on a refusal. That information travels on the idle event in the stream, next to `stop_reason`. The Rust SDK models it as an `Option` named `stop_details` on `SessionStatusIdle`, and its `kind()` method says which sort of early stop occurred.

```rust
use anthropic::types::beta::sessions::events::BetaManagedAgentsStreamSessionEvents as Event;

match event {
    Event::SessionStatusIdle(idle) => {
        if let Some(details) = &idle.stop_details {
            eprintln!("Stopped early: {}", details.kind()); // such as a refusal
        }
        println!("Stop reason: {}", idle.stop_reason.kind());
    }
    _ => {}
}
```